**Q: My boss wants every number on our marketing dashboard refreshed in real time. Isn't that what Anthropic's marketing plugin recommends too?**

No. The plugin's performance-report skill says a dashboard's update cadence should match the decision cadence, meaning how often decisions are made on that data. Its examples are real-time updates for paid channels and weekly updates for content. The skill has two other rules on presentation. A dashboard should stay on one page or screen, with detail moved to an appendix. It should also use color coding consistently: green means on track, yellow means at risk, and red means off track.